A school district's IT coordinator runs a third-party (3P) deployment of Claude Desktop. Staff build live artifacts, and she wants those to stop making their own requests to Claude and to people's connectors. She also doesn't want staff choosing design systems yet.

Claude Desktop v19.9903.0 (2026-12-10) added three 3P settings that cover these wishes, each acting when set to `false`:

- `artifactsClaudeEnabled` stops live artifacts from asking Claude.
- `artifactsConnectorsEnabled` stops live artifacts from calling people's connectors.
- `artifactsDesignSystemsEnabled` (beta) keeps people from adding or picking a design system for Design and Slides.

The coordinator sets all three to `false`. A different district that wanted artifacts to keep asking Claude but leave connectors alone would set only `artifactsConnectorsEnabled` to `false`.